An Enterprise organization that turns on Chat and Cowork unified, the new unified Claude experience, can keep using its existing API access keys. To reach the conversations that members have in this experience, a team uses the Compliance API. For analytics about the experience, the tool is the Analytics API. The same rule about existing keys holds for the Admin API.